Analysts at a long-short fund hold frequent calls with industry experts, and the transcripts pile up on the desk of one compliance officer. He worries that somewhere in them an expert has said something about a company that the public does not yet know and that could matter to its investors.

Anthropic's guide "The AI investment firm" describes Claude helping with this. Claude goes through expert-call transcripts and flags possible material nonpublic information, abbreviated MNPI. What it marks is possible MNPI, and the flags go to the compliance officer to review. The guide groups this task with surveillance-alert review, in which Claude rates flagged trades and messages and drafts a recommendation while the officer makes the decision.